Setting a thinking budget by hand and letting the model judge the amount itself are two separate approaches on Claude Platform, and each has its own name. The hand-set approach, used on earlier models through `budget_tokens`, is extended thinking. The self-judged approach, which a developer steers with `effort`, is adaptive thinking. Claude Sonnet 5 uses the second of these, so `effort` is the control to reach for on that model.